Anthropic's AI-native SDLC playbook (August 21, 2026) gives three examples of control-band monitoring, where a deterministic script invokes a Claude agent once a metric leaves its expected range. If CI test failure rate breaches 3σ, the agent quarantines the flaky test or opens a revert PR, and the review gate decides. If post-deploy 5xx rate breaches 3σ with a deployment in the window, the agent triggers the existing rollback pipeline. If PR cycle time trips a drift rule, the agent writes a report for engineering leadership, which the playbook says shows the harness works for process metrics as well as production ones.